`/code-review` is the command that has Claude review the changes itself in Claude Code Desktop, the Code tab of the Claude desktop app. It is entered in the prompt box:

```
/code-review
```

The command complements the diff view, where you inspect Claude's modifications file by file and comment on specific lines yourself before committing. Pro, Max, Ultra, Team, and Enterprise subscriptions give access to the Code tab.